Before a wedding-photography studio builds an assistant that sorts shoots into albums, its lead developer fills in a short checklist: where can this run, how mature is it, and is anything stored?

Claude Managed Agents answers each line. It is in beta on four platforms: the Claude API, Amazon Bedrock, Claude Platform on AWS, and Claude Models on Google Cloud (Anthropic managed). Its beta header is:

```
managed-agents-2026-04-01
```

On storage, Managed Agents is not eligible for zero data retention (ZDR). The one exception is self-hosted Managed Agents under Legacy ZDR. Sessions are stateful resources, and their transcripts persist until you delete them. The developer therefore marks the feature as beta on all four platforms and adds session deletion to the plan.